A structured knowledge base kept by k-ID's legal team, not model memory, is the stated basis for the answers of one plugin in the Claude marketplace. This is the listing's own description of where the plugin's responses on children's digital safety regulation come from. The plugin in question is neimo., the regulatory research assistant offered by k-ID.